**Our MCP server has set `includeContext` to `"allServers"` on its sampling requests for ages. Still fine?**

It's best dropped. In Model Context Protocol (MCP) Sampling, where a server requests a language model generation via the client, the `includeContext` values `"thisServer"` and `"allServers"` are deprecated (SEP-2596) and will be removed no later than Sampling itself.

Servers SHOULD avoid both values. A simple way is to omit `includeContext`, since it defaults to `"none"`. If you keep one for now, your server SHOULD NOT send it unless the client declares the `sampling.context` capability. The wider Sampling feature is deprecated as of protocol version `2026-07-28`, and existing implementations SHOULD migrate to LLM provider APIs.